An engineer inherits a Python script that groups similar support tickets for a home-appliance maker. The script compares tickets using Voyage AI embeddings, vectors that represent text so that semantic similarity can be measured. The company uses Voyage AI by MongoDB because Anthropic does not offer an embedding model. Its environment has not been updated in a long while, and the engineer has just been handed a new model API key created in MongoDB Atlas.

The package version is the thing to check before swapping the key in. A model API key from Atlas needs version 0.3.7 or later of the official `voyageai` Python package. Anything older than 0.3.7 falls short of that requirement. The install command is:

```bash
pip install -U voyageai
```

With a qualifying version in place, `voyageai.Client()` creates the client object that embeds the ticket text.